**Q: How do I let `vault` see my saved credentials while it stays inside Claude Code's sandbox?**

Add the location where the tool saves its credentials to the `sandbox.filesystem.allowRead` list in your user settings. Claude Code's Bash sandbox hides those credentials by default, and this entry makes them readable again. The same fix applies to `aws`, though AWS profiles that assume a role or use SSO also need `sandbox.filesystem.allowWrite` entries.

The entry isn't scoped to one program: any sandboxed command can read that location once it's on the list. If your organization restricts `allowRead` to managed settings, you can't make this change yourself, so ask your administrator.